**Q: I've shipped plenty of servers and my own test suite passes. Is there anything Claude-specific I should run before submitting my MCP server to the Connectors Directory?**

Yes, test it in Claude itself. Add the server to Claude as a custom connector, then call each of its tools from a conversation. Cover every tool, since the check is per tool and a single successful call doesn't complete it.

The developer portal at claude.ai/directory/manage has a step named **Test & launch** that asks you to confirm you did this, so finish the test before you start the submission. It sits on the pre-submission checklist with having an `https://` URL, working authentication for Claude's client, annotated tools, and your listing materials.